A merchandiser worries that an assistant might rewrite a product description it never fully read, or draft a discount deeper than intended. In the merchant-mcp-server of Anthropic's anthropics/commerce-agents repository, such edits go through five staged-write tools, which prepare a change rather than make it live, and all five are subject to guardrails. Each has its own precondition built on provenance, the record left by earlier reads on the connection. `stage_listing_update` needs provenance plus a `get_listing` read, which covers her first worry. `stage_promotion` needs provenance and has a depth cap, which covers the second. `stage_price_update` and `stage_inventory_action` need provenance. `stage_campaign` needs provenance when it names a campaign.